An MCP client that keeps asking a server for the same unchanged data does work it could have skipped. The 2026-07-28 version of the Model Context Protocol specification addresses this by letting clients keep responses for some results and reuse them instead of fetching again. A server that already sends change notifications can use this mechanism alongside them, because the two complement each other and may operate together. The specification calls the feature caching.